Usage and cost reports are the data tier that permits dollar figures as the main claim in a Claude API cost-optimization report. When a workload's profile was built from them, each lever's savings ceiling (its upper bound on savings) is written as a dollar range and carries the label `measured`. Profiles built on weaker data, such as app-side `usage` logs, a reported bill total or a code read, use other units.